Before any message goes to a Claude model, code using an Anthropic SDK needs a client object. The line that produces it depends on the language:

- Ruby: `client = Anthropic::Client.new`
- PHP, after `use Anthropic\Client;`: `$client = new Client();`
- Java: `var client = AnthropicOkHttpClient.fromEnv();`
- Go: `client := anthropic.NewClient()`
- C#: `var client = new AnthropicClient();`
- TypeScript: `const client = new Anthropic();`
- Python: `client = anthropic.Anthropic()`

Note that the Java client comes from a static `fromEnv()` call and the Go client from a package function.